`scarches_mapping.md` is a reference file in the scvi-tools skill of the bio-research plugin, which lives in Anthropic's knowledge-work-plugins GitHub repository. Its path is `bio-research/skills/scvi-tools/references/scarches_mapping.md`. Titled "Reference Mapping with scArches", the file covers how to use scArches (single-cell architecture surgery) to map query single-cell data onto pre-trained reference models without retraining from scratch.